**Q: Where does Grafana Labs see AI and observability heading?**

Maurice Rochau, Senior Product Manager at Grafana Labs, predicted in Anthropic's case study that "AI will greatly shape the observability space." He called the combination of humans and agents powerful and described a division of labor: agents help sift through relevant incidents and data to give a cohesive map of the situation, while people focus on delivering fixes. On the product side, Grafana, which uses Claude to power Grafana Assistant, planned to explore Model Context Protocol integrations further. The aim was deeper capabilities that give customers more tools for solving observability challenges.